**Architecture decision record: who retries a refused Claude API request**

*Status:* accepted.

*Context.* The Claude API can answer a request with a refusal, meaning a response with `stop_reason` set to `refusal` and no answer or only part of one. Repeating the request on the same model usually brings the same result. Fallback, which sends the identical request to another model with its own safeguards, can usually get an answer. Our service has routing rules of its own for choosing that second model.

*Options considered.*

- **Server-side fallback.** The API performs the retry inside a single request. It is in beta, and only permitted models can be named.
- **Client-side fallback.** One setting on the SDK client turns it on. It is also in beta, and every retry is a further request.
- **Our own retry.** This is the option meant for custom logic, and we write the code.

*Maturity.* Refusals and fallback as a whole are listed as stable on the Claude API, Amazon Bedrock (bedrock-runtime included), Claude Platform on AWS, Claude Models on Google Cloud (both Anthropic managed and Google managed) and Microsoft Foundry. The beta label belongs to the server-side and client-side options.

*Decision.* We write our own retry, because we need custom logic.

*Consequences.*

1. The retry redeems fallback credit, so that we avoid paying for a second cache write.
2. If we later turn on Resumable Messages, the retry has to change. A refusal then leaves the interrupted block out of `content` and can return a token for resuming on another model, and that token replaces the fallback credit token.
3. Answers served after a fallback come from the second model, which might be less capable than the first.